Anyone who wants to read the system prompt behind Claude Opus 5 when it runs on claude.ai or in the Claude apps can do so, because Anthropic has made the text public. It sits among the Claude Platform release notes, on the system prompts overview page, under the heading for Claude Opus 5. The direct link is https://platform.claude.com/docs/en/release-notes/system-prompts/overview#claude-opus-5.